**The dispatcher and its sandboxes are stopped, servers are still up, and the new proxy is ready. We're mid-prep for a self-hosted Claude Managed Agents upgrade from 0.16.0 on Kubernetes. I was going to put the proxy settings in the new release's values file only and apply its chart. Right?**

Not for this change. Start by proving the route: read a session through the new proxy or address, and continue only when the request returns `200`.

Then add any dispatcher settings to the sandbox values files of both releases, old and new. Apply them with the chart of the release that's currently running. If a `.spec.replicas` conflict comes up, resolve it. Start the dispatcher again only after the settings have applied, since changing them on a running dispatcher can delete sessions' files.